By the tenth turn of an agent loop that adds one base64 screenshot per turn, a Claude API request contains the complete bytes of all ten screenshots, because the full conversation history is sent each time. That accumulation can significantly increase both request size and latency. Replacing embedded data with references keeps the payload small regardless of image count. Outside the base64-only platforms, Amazon Bedrock and Claude Models on Google Cloud (Google managed), the reference is a `file_id` obtained by uploading each image to the Files API.